**What does Claude tell me at the end of `/create-docker-mcp-tunnel`, and is what it built meant for real deployments?**

The command, part of the mcp-tunnels plugin in anthropics/claude-plugins-official, instructs Claude to finish by summarizing the deployment directory, the routes configured, the tunnel domain and the exact URL at which Claude reaches your MCP server. It also has Claude remind you that the tunnel token is a live secret stored in `$DIR/.env`, where `$DIR` is the deployment directory (`./mcp-tunnel` by default). That file is set to chmod 600 and gitignored.

The result is a local-testing setup. For a hardened or programmatic-access deployment, the command has Claude point you to the "Deploy with Docker Compose" or "Deploy with Helm" guides.